**Q: Can forks nest? I'd like my Claude Code fork to split into three more forks and try each approach.**

No. In Claude Code, a fork can't spawn further forks. A fork is a subagent that inherits the whole conversation instead of starting fresh, and although it has the same system prompt and tools as its parent, creating another fork isn't open to it.

To compare three approaches from one starting point, start all three forks from the main conversation. You can start a fork yourself with `/subtask` followed by the task:

```text
/subtask draft unit tests for the parser changes so far
```

If agent view is turned off, `/subtask` isn't available and `/fork` starts the forked subagent instead.